**Deprecated usually means "still works," right? I assumed our retry handler could fall back to a fixed thinking budget on any newer Claude model if adaptive thinking gave poor answers.**

That assumption holds for Claude Opus 4.6 and Claude Sonnet 4.6, where extended thinking (a fixed `budget_tokens` budget) is deprecated but still accepted. It fails on Claude 4.7 and later models, Claude Opus 5.6 among them. On those models the Claude API answers `thinking.type` set to `"enabled"` with a 400 error, so no path leads back from adaptive thinking, and your fallback request would simply fail.

Keep `thinking.type` at `"adaptive"` on Claude 4.7 and later, and control the depth of thinking with `output_config.effort`. Pick the level by comparing effort levels on your own evaluations.